**I lead a technology group and we're about to put AI agents into production. Before I sign up for Anthropic's executive briefings webinars, what do they actually cover?**

Each briefing in Anthropic's "Claude in Production: Executive Briefings" series takes on a single question that an organization faces when AI models and agents go into production. Anthropic names four such questions. One is how to run the rollout with visibility into how Claude is being used. Another is how to think about cybersecurity in what Anthropic calls "the new era of LLM models," meaning large language models. The remaining two are how safeguards work and how to evaluate the newest Claude models.